**Limiting a main-thread agent to certain subagent types**

You start Claude Code with `claude --agent` so that a `coordinator` agent drives the session, and you want it to delegate only to `worker` and `researcher` subagents. Put those type names in parentheses after `Agent` in the coordinator's `tools` field:

```yaml
tools: Agent(worker, researcher), Read, Bash
```

This is the `Agent(agent_type)` syntax. Don't count on it when the coordinator is itself spawned as a subagent: in that role the parenthesized names are disregarded, and its spawning is allowed as far as the depth limit.